Jobs at a 3D-printing service finish 15 to 40 minutes apart, and after each one an agent sends Claude a long materials handbook along with the print log. To keep the handbook from being processed afresh, the developer fires a throwaway request every four minutes.

The Claude Messages API has a setting that replaces this trick. Prompt caching, which reuses an already processed prompt prefix, keeps entries for 5 minutes by default, and a 1-hour duration is also offered. Request it by including `ttl` in the `cache_control` definition:

```json
"cache_control": {
  "type": "ephemeral",
  "ttl": "1h"
}
```

The 1-hour duration costs extra, and it is available on every platform that supports prompt caching. If one request mixes both lifetimes, the 1-hour cache entry must appear before any 5-minute entries.